Priya is a freelance photographer with two wishes: a place to show her best work, and a way for clients to reserve a session. She assumes these call for two different services, since one is a simple site and the other behaves like software.

According to its listing in the Claude marketplace, the Macaly Cloud plugin covers both kinds of project. On the website side, it names business websites, landing pages, portfolios and blogs. On the application side, it names custom applications such as CRMs (tools for managing customer relationships), customer portals, dashboards, booking systems and internal tools. Priya's showcase is a portfolio and her reservation tool is a booking system, so both appear among the listed uses. She would describe each one to Claude, which can create it and publish it through Macaly Cloud.